**What to record when a Zoom API call fails**

A log entry for a failed Zoom REST API call can cover both the error and the call behind it. The error side is the status, code and message, stamped with `new Date().toISOString()`. The call side is the endpoint, method and userId. The resulting `logEntry` object is output as JSON, and forwarding to a monitoring service stays commented out:

```javascript
console.error('API Error:', JSON.stringify(logEntry, null, 2));

// Send to monitoring service
// monitoring.track(logEntry);
```

The Zoom plugin's common-errors reference, in Anthropic's knowledge-work-plugins repository, recommends this practice and implements it as `logApiError(error, context)`.